Legora uses Claude Code to accelerate its software development. This is separate from the role that Claude plays inside Legora's legal platform, where it powers assistant tools, document review and intelligent workflows for lawyers. Anthropic's customer story presents the adoption of Claude Code as part of an expanding collaboration between Anthropic and the European legal technology company.